**I've run Claude Code for a while and always assumed an admin's only say over prompt caching was on or off. Am I missing something?**

You have two controls, and both go in the `env` block of Claude Code's managed settings:

- `DISABLE_PROMPT_CACHING`, set to `"1"`, turns prompt caching off for all models across the organization.
- `CLAUDE_CODE_PROMPT_CACHE_TTL` sets how long the main conversation's cache lasts.

Pick according to your goal. Claude Code manages prompt caching by itself unless it is disabled, and caching makes sessions faster and more cost-efficient by reusing content the API already processed. If your concern is the cache's lifetime, use `CLAUDE_CODE_PROMPT_CACHE_TTL` and leave caching on. Disabling is the option that is occasionally useful for debugging caching behavior with a particular model or provider.